Kepler, the startup behind the Kepler Finance research platform, benchmarked all frontier models. On straightforward queries the models performed comparably. On long, multi-step plans with interdependencies, all but Claude started taking shortcuts or losing track of constraints by the fourth or fifth step. CEO Vinoo Ganesh said that on Kepler's workloads Claude "consistently held the plan together." Anthropic's April 30, 2026 article reporting the result does not name the Claude version that was benchmarked, though it says Kepler's pipeline used Opus 4.7 for complex reasoning and Sonnet 4.6 for more constrained stages.